Finding out which rate limits a particular workspace has takes a GET request to /v1/organizations/workspaces/{workspace_id}/rate_limits. The entries are `anthropic.BetaWorkspaceRateLimit` values, delivered in a `*pagination.PageCursor`, not a `*pagination.Page`. In Go, the Anthropic SDK wraps this request in the beta method `List` of the `RateLimits` sub-service, written `client.Beta.Organization.Workspaces.RateLimits.List`. Pass it a context, the workspace ID and the list params struct.

```go
limits, err := client.Beta.Organization.Workspaces.RateLimits.List(ctx, workspaceID, anthropic.BetaOrganizationWorkspaceRateLimitListParams{})
```